**Testing an idea before writing the integration**

Would an agent be any good at drafting shift handover notes? An engineer at a bottling plant wants an answer before lunch, without installing an SDK. The console on the plant's self-hosted Claude Managed Agents server, a webpage at the server's API address, lets him try it:

1. Select **Agents** in the sidebar and click **Create agent**.
2. Select a starting point, such as **Blank agent**, enter a name, and click **Create agent**. The agent's page opens.
3. Click **Start session**, select an environment, and click **Create session**. The session's page opens.
4. Enter a message in the box at the bottom of the page and send it.

The page updates as the agent works. A blank agent's built-in tools, such as `bash`, run on a worker, so he selects an environment that a worker is polling.